Install as app is a beta Claude feature that turns an artifact, something Claude makes for a user, into an app on a Mac, Windows, or Linux computer. The installed app has its own window and icon and opens like any other app. When the user explicitly allows it, the app can also interact with the operating system. The feature lets people build custom apps and share them. These apps aren't available on web or mobile. A browser's "Add to Dock," "Add browser shortcut," and "Add to Home Screen" options are different: they only add a shortcut and lack the desktop features.